**The `anthropic-allowed-org-ids` header**

`anthropic-allowed-org-ids` is the HTTP header that a network proxy injects to enforce Tenant Restrictions, Claude's network-level access control for Enterprise plans and Console organizations. Its value is a comma-delimited list of organization UUIDs, written with no spaces between values:

```
anthropic-allowed-org-ids: <org-uuid-1>,<org-uuid-2>,...
```

A company that allows only itself sets the value to its own UUID. To allow multiple organizations, such as partners, the administrator lists each UUID.